"Why does it work for their account and give us a `404`?" asks a contractor who builds document search tools for two clients. The same setup script registers an event notification URL for one client and fails for the other, which stores its data in its own bucket.

Organization webhooks, a beta feature, need a Claude API organization with the feature turned on. Without it, requests return a `404`. The first case that fits decides access:

1. An organization with HIPAA readiness enabled can't use organization webhooks.
2. An organization that can use customer-managed encryption keys has them.
3. Any other organization contacts its Anthropic account team to request access.

An organization that has only customer-owned storage falls in the third case, so the second client must ask its account team. Order matters: HIPAA readiness rules the feature out even where customer-managed keys are available.